A new group of security controls may show up one day in a Security posture response from Claude Platform's Compliance API, and the right handling is to give it its own bucket. Today's groups number 10: `identity_access`, `data_privacy`, `capabilities`, `connectors_integrations`, `chats_desktop_mdm`, `cowork_admin_console`, `cowork_desktop_mdm`, `claude_code_admin_console`, `claude_code_managed_settings` and `healthy_adoption`. This Python code, run on a parsed response `posture`, accepts unknown groups by keying on whatever `section` contains:

```python
groups = {}
for c in posture["controls"]:
    groups.setdefault(c["section"], []).append(c)
```